Some Claude API conversations contain many routine user turns and a few demanding ones, and testing effort levels on them yields a mixed result: only certain tasks benefit from more thinking. The economical response is to keep ordinary turns at the lower level and raise it just for the demanding turns. How the change is made matters, because altering the top-level effort setting partway through a session invalidates the prompt cache. The form that preserves the cached prefix is per-message effort, which is the one to use wherever it is accepted.